**Prefix check failures and the invalid `signature` error**

The prefix check is applied to every Claude Fable 5.2 request to catch edits to earlier turns. Change `system`, `tools` or earlier messages mid-conversation, and the thinking that already follows the change becomes invalid. Sending it back later yields a 400 error that begins:

```text
messages.5.content.0: Invalid `signature` in `thinking` block. The block is bound to a different conversation.
```

Resubmitting an identical request body produces the error again, so a retry is no remedy.